Priya runs infrastructure for a company with several Anthropic workspaces. A colleague set up an address that receives notifications for the whole organization, and she wants her Terraform configuration to read its details.

The Anthropic Terraform provider, in public beta and installed from the source address `anthropics/anthropic`, has a data source for this: `anthropic_beta_organization_webhook`. It represents a webhook endpoint, which is an HTTPS URL that receives a signed request for each event it subscribes to. This kind of endpoint belongs to the organization rather than to one of its workspaces, which matches what Priya's colleague created. She looks it up by its ID:

```hcl
variable "webhook_endpoint_id" {
  type = string
}

data "anthropic_beta_organization_webhook" "org" {
  webhook_endpoint_id = var.webhook_endpoint_id
}
```

Because the provider is beta software, breaking changes may require her to update the configuration later.